Rosa runs a small yoga studio. She plans her social posts in one window, answers client messages in another, and checks bookings and membership deals in a third. All of it already lives in her CRM, the customer relationship management system that holds her client records, and she wonders whether it can be linked to Claude.

The Claude marketplace lists a plugin for this kind of link: AI Social Hub by MakeBox. Its listing says that it connects an authorized CRM location for five areas of work: social planning, contacts, conversations, calendars and deals. Those areas match the windows that Rosa has been switching between.

The location has to be an authorized one. Rosa signs in to MakeBox and connects her location, and MCP access is a separate subscription. The plugin's page has an "Add to Claude" button, which opens in a new tab.